A team deciding where to run an agent whose faster model asks a higher-intelligence model for a plan has three platforms to choose from. Claude Models on Google Cloud (Anthropic managed) is one, and the others are Claude Platform on AWS and the Claude API. On those last two, the team may build with either Managed Agents or the Messages API, as both carry beta support. The capability in question is the advisor tool, a beta feature on all three platforms.